During a town library's Zoom Q&A, Grace's Windows bot answers questions in chat. She wants each answer attached to the conversation it belongs to instead of posted on its own.

In the Zoom Windows Meeting SDK, a reply is tied to its thread by a thread ID. The chat example in the partner-built Zoom plugin, in Anthropic's knowledge-work-plugins repository, says to get that ID from `IChatMsgInfo::GetThreadID()`. `IChatMsgInfo` is the message object, and incoming messages reach the `onChatMsgNotification` callback as `chatMsg`. The ID then goes on the reply through `SetThreadId(const zchar_t*)` on the builder, `IChatMsgInfoBuilder`. The capitalization differs: the getter ends in `ID` and the setter in `Id`.

With the value from `GetThreadID()` held in `threadId` and her answer in `message`, she builds the reply as the example does:

```cpp
builder->SetContent(message);
builder->SetReceiver(0);
builder->SetMessageType(SDKChatMessageType_To_All);
builder->SetThreadId(threadId);  // Reply to existing thread
IChatMsgInfo* msgInfo = builder->Build();
```